**Recognizing Claude's pre-tool note in a stream**

A Claude API stream from a model such as `claude-sonnet-5-6` may go quiet for several seconds and then deliver text in a `thinking` block, which is expected. The block's `thinking_delta` events come first, its `signature_delta` follows, and only afterward does the tool call start:

```sse
event: content_block_delta
data: {"type":"content_block_delta","index":1,"delta":{"type":"thinking_delta","thinking":"Tokens in auth.py last an hour. Checking whether session.py refreshes them."}}

event: content_block_delta
data: {"type":"content_block_delta","index":1,"delta":{"type":"signature_delta","signature":"Es8CCkYICxIM..."}}

event: content_block_stop
data: {"type":"content_block_stop","index":1}

event: content_block_start
data: {"type":"content_block_start","index":2,"content_block":{"type":"tool_use","id":"toolu_01A09q90qw90lq917835lq9","name":"read_file","input":{}}}
```

Under the thinking setting `display: "updates"`, which needs the `thinking-display-updates-2026-08-18` beta, the first delta containing text is the client's signal that the block is a progress update.